Ad platforms need a learning period, so a newly launched campaign should run for a minimum of 7 days before anyone judges it. Moving budget from one campaign to another calls for 30 days in which both have been running. When an account falls short of such minimums, Claude is instructed to state that the data is not enough to call it, describe what it looks like so far, and name what it would want before changing anything. These rules belong to the ad-manager skill's diagnostics reference, part of Anthropic's Small Business plugin.